**A JWT in the wrong place**

If code inside an agent sandbox obtains a JWT that fits one of your federation rules, or your app's client authentication, it could present itself as one of your service accounts or as the app. A sandbox serving a Linked billing customer (Claude Platform OAuth, in beta) therefore has to be unable to get one. Two things are denied to it for this reason: access to a cloud metadata server and a mounted identity token.